To tell a genuine Zoom Team Chat webhook from a fake one, a server recomputes the signature with its secret token. It joins `v0`, the value of the `x-zm-request-timestamp` header and the JSON body with colons, takes the HMAC-SHA256 of the result as hex, and prefixes `v0=`. A match with the `x-zm-signature` header means accept; anything else means reject. The Zoom plugin for Claude sets out these steps as the verification flow in its Team Chat webhook guide:

```
1. Extract signature and timestamp from headers
2. Construct message: "v0:{timestamp}:{JSON body}"
3. Calculate HMAC-SHA256 with secret token
4. Compare calculated signature with header signature
5. Accept if match, reject if mismatch
```